**Q: Inside `SKILL.md`, how do I point Claude to another file in the skill? Since it's served over MCP, I assumed I need the full `skill://` address.**

Use a plain relative path instead. In the `SKILL.md` of a skill served from an MCP server, you name another file in the skill the simple way, such as `templates/form.md`.

The full address belongs in the skill's `skills/list` entry. There, the `resources` array lists the same file with a `uri` such as `skill://pdf/templates/form.md`, plus its `digest` and `size`. You need that listing as well as the mention in `SKILL.md`, because Claude uses a loaded skill's file only if you listed it and its bytes match.